A rule that rejects tokens today can begin admitting them once self-hosted Claude Managed Agents leaves 0.17.0 or an earlier release. The exposure is in services that check the tokens agents present and that deny access based on `sub`. If you run one, revise its rules during the move to 0.20.0 so that they account for the new agent token claims.